On Google Cloud Storage, Enterprise Frontier Safeguards (EFS, in beta) retries a failed write of Sealed Safety Data, the encrypted prompts, responses, and model reasoning. Both deadlines count from the time of the request. Restore the bucket within about 46 hours, and keep each workspace on that bucket, or you can lose the data. By about 72 hours, Anthropic stops retrying and deletes it. Nobody can recover the data after deletion.